Sharing scope describes who can reach a custom Agent Skill, a package of instructions and resources uploaded for Claude to use, and it differs by product. On the Claude API the scope is workspace-wide: every member of the workspace can access the Skills uploaded there. Uploads go through the Skills API (`/v1/skills` endpoints). Claude Code and Claude Models on Google Cloud (Anthropic managed) follow their own sharing models.